**Q: If I use webhook.site as my Zoom redirect URL, it takes care of getting the tokens for me, doesn't it?**

It doesn't. The OAuth setup guide of the partner-built Zoom plugin (in Anthropic's knowledge-work-plugins repository) notes that `webhook.site` is not a full OAuth app backend, so you still exchange the code for tokens yourself. Its role is capture. With a redirect such as the one below, it is the fastest way to catch the authorization redirect once, with no local server:

```text
https://webhook.site/your-token
```

The callback shows up as a captured request, with `code` in the query string. That authorization code is sensitive, so exchange it immediately, use this method only for short-lived development testing, and avoid shared or long-lived capture URLs.